# The Layout of a Large Claude Code Plugin

The plugin-dev plugin in Anthropic's GitHub repository anthropics/claude-plugins-official contains a skill named plugin-structure, which gives guidance on Claude Code plugin architecture and directory layout. One of its example files, `examples/advanced-plugin.md`, is titled "Advanced Plugin Example". It presents enterprise-devops, a made-up sample, as a complex, enterprise-grade plugin with MCP integration and advanced organization.

The manifest, the JSON file that describes the plugin, is the only file in the `.claude-plugin/` folder, at `.claude-plugin/plugin.json`. The rest sits at the plugin root: the directories `commands/`, `agents/`, `skills/`, `hooks/`, `servers/`, `lib/` and `config/`, along with the `.mcp.json` file.

Under `skills/`, each skill has a directory of its own. The three in the sample are kubernetes-ops, terraform-iac and ci-cd-pipelines. Every one holds a `SKILL.md` file and a `references/` folder. The kubernetes-ops skill also has `examples/` and `scripts/`, terraform-iac adds only `examples/`, and ci-cd-pipelines has neither. The manifest contains no `skills` field.

The `hooks/` directory separates configuration from scripts. Configuration is in `hooks/hooks.json`, and the shell scripts are sorted by purpose under `hooks/scripts/`. The `security/` folder holds scripts such as scan-secrets.sh, `quality/` holds scripts such as verify-tests.sh, and `workflow/` holds scripts such as notify-team.sh.

Three more directories hold supporting material. The `servers/` directory bundles the plugin's own MCP server code, the programs that connect it to Kubernetes, Terraform and GitHub Actions. Shared code goes in `lib/`, split into `core/`, `integrations/` and `utils/`. The `config/` directory keeps per-environment JSON settings in `config/environments/` (production, staging and development) and YAML templates in `config/templates/`.